A new hire at a design agency tries to launch Claude from the Extensions menu in Google Docs. A Google screen lists permissions, she clicks cancel out of habit, and nothing opens. The colleague beside her never saw such a screen.

Google may ask a user to review permissions before Claude for Google Workspace, the beta sidebar in Docs, Sheets, and Slides, opens. Cancelling that screen means Claude doesn't open. She goes back to Extensions > Claude > "Open Claude", reviews the permissions, and clicks "Allow" if she accepts them. Her colleague's experience fits the other case: a user shouldn't see the screen when an admin installed Claude for them and has already granted these permissions.